How does a team without any test suite learn whether a harness change that protects earlier thinking also hurt answers on Claude Haiku 5.5? It takes 20-30 real captured conversations and freezes them. Each is scored in the least costly way that works: an automated checker, a short rubric, or a diff against golden outputs. Configurations are replayed one at a time, with pass rate shown next to the share of conversations that broke, over three arms under a single approved budget. That is the minimal eval recipe for behavior-affecting preserved-thinking fixes on the Claude API.